**Pasting a fresh token from the vault every morning**

A site reliability engineer gets short-lived tokens from her team's vault. Several times a day she fetches a new one, exports it and restarts Claude Code.

The `apiKeyHelper` setting in Claude Code replaces that routine. It runs a shell script and uses the script's output as the credential, which suits dynamic or rotating credentials such as short-lived vault tokens. She writes a script that prints the current token and configures `apiKeyHelper` to run it.

She also has to stop exporting the old variables. The helper ranks below `ANTHROPIC_AUTH_TOKEN` and `ANTHROPIC_API_KEY`, so either can win over it, and it ranks above `CLAUDE_CODE_OAUTH_TOKEN`. A script that takes longer than 10 seconds triggers a warning notice. The setting applies to the CLI and surfaces that wrap it, such as the VS Code extension. Claude Desktop and cloud sessions don't call it.